`/code-review` is a command that you run in a Claude Code session to get a code review, and it works on any plan:

```
/code-review
```

It is an alternative to the Code Review feature, in which Claude reviews pull requests in GitHub repositories. That feature needs a Team or Enterprise plan and has to be turned on by an Owner or Claude Ship admin of the Claude organization.